HTML escaping, in the Claude for Legal dashboard template, is described as the HTML-surface equivalent of the formula-injection defense applied to Excel output. The threat is the same in both cases: attacker-controlled cell content. The execution surface differs, being browser JS instead of a spreadsheet formula. The template, from Anthropic's claude-for-legal repository, adds: "A dashboard the reviewer opens in a browser is a trust boundary; treat it like one."